The `video-sdk/windows` skill belongs to the Zoom plugin, a partner-built Claude plugin kept under `partner-built/zoom-plugin` in Anthropic's `knowledge-work-plugins` repository on GitHub. Its subject is the Zoom Video SDK for Windows. The skill describes that SDK as a C++ integration for video sessions, raw audio/video capture, screen sharing, recording and real-time communication.

```yaml
name: video-sdk/windows
description: "Zoom Video SDK for Windows - C++ integration for video sessions, raw audio/video capture, screen sharing, recording, and real-time communication"
```